**Why does my session's event stream say nothing about memory sync problems?**

*I run Claude Managed Agents with a self-hosted sandbox and an attached memory store. Something seems off with syncing, but I've gone through the session events twice and found no complaint. Where should I be looking?*

Look at your worker's log. In a self-hosted environment (`config.type: "self_hosted"`), the SDK's `EnvironmentWorker` for Python, TypeScript or Go downloads each memory store and syncs it in the background. When a mount fails or a background sync fails, the worker logs the failure and does not report it to the session. A clean event stream therefore doesn't prove that memory is healthy. Start with the output of the worker process that handled the work item.